Among the SDKs that offer the beta tool runner for the Claude API, one keeps recording the conversation no matter what the loop body does to the request settings. That SDK is Go. Its runner, which executes the tools Claude calls and sends back their output, always adds Claude's message and the tool results to the history. An edit to the public `Params` field, such as `runner.Params.MaxTokens = 2048`, cannot switch that behavior off, so it does not discard a turn.